**Finding the code behind a refused storage request**

To learn why an Admin API request for customer-owned storage was refused, the method depends on the SDK language. Rust developers won't find the response body in the error's text and should use the API error's `error_code()` method. With the other Anthropic SDKs, reading the error's text is enough, because it holds the full body, including `error.details.error_code`. Customer-owned storage belongs to Enterprise Frontier Safeguards, which is in beta.